**Q: Global Admin here. What exactly do I open to approve Graph access for Claude for Outlook?**

Open this admin consent link in a browser where you are signed in to your Microsoft 365 tenant:

```
https://login.microsoftonline.com/organizations/v2.0/adminconsent?client_id=c2995f31-11e7-4882-b7a7-ef9def0a0266&scope=https://graph.microsoft.com/Mail.ReadWrite%20https://graph.microsoft.com/Calendars.Read%20https://graph.microsoft.com/User.Read%20offline_access&redirect_uri=https://pivot.claude.ai/auth/callback
```

Microsoft displays a permissions screen, and you select Accept. This one-time Microsoft Graph grant covers the whole tenant and lets Claude for Outlook read mail and calendar data. A Cloud Application Administrator can do it as well as a Global Administrator.

If your organization's policy does not permit consenting to a third-party multi-tenant application, register a single-tenant application in the Microsoft Entra admin center and skip this link.